# Annotated command: a chat file download, line by line

The command below saves a PDF attached to a claude.ai chat, using the Compliance API that is available to Claude Enterprise organizations.

```bash
curl --fail-with-body -sS \
  "https://api.anthropic.com/v1/compliance/apps/chats/files/claude_file_01UaT9wBcDfGhJkLmNpQrSv7/content" \
  -H "x-api-key: $ANTHROPIC_COMPLIANCE_ACCESS_KEY" \
  -H "anthropic-version: 2026-10-21" \
  --output "dashboard_mockup_v1.pdf"
```

**The URL.** The `files` segment is correct because this ID was listed in a message's `files` array. An ID from `generated_files`, the array of files that Claude created through tool use, calls for `generated-files` in that position. That holds for every ID in the array, including one that happens to start with `claude_file_`: Download a Claude-generated file and Get generated-file metadata accept them all.

**`x-api-key`.** The value is a Compliance Access Key with the `read:compliance_user_data` scope. An Admin API key gets 403 Forbidden on this endpoint.

**`anthropic-version`.** The request sends `2026-10-21`.

**`--output`.** The saved name is given by hand. curl's `-J` (`--remote-header-name`) normally takes it from `Content-Disposition`, but the API sends the name in the `filename*` form, which that option does not read.

**Turning it into a loop.** Once a script fills in `--output`, the name comes from the file's `filename` field (in chat messages or Get file metadata) or from a decoded `filename*`. Either value is untrusted input. Strip everything except the base name, allow only characters that the filesystem handles safely, and reject any name whose first character is `-` or `.`. A value such as `../notes.pdf` shrinks to `notes.pdf`, while `.profile` is refused.